# The four main Zoom MCP tools compared

Zoom's hosted MCP server, as bundled in the partner-built Zoom plugin in Anthropic's knowledge-work-plugins repository, currently offers four tools. The plugin's `zoom-mcp` skill catalogs their key parameters and the OAuth scope that each one needs.

| Tool | Required parameter | Other key parameters | Scope |
|---|---|---|---|
| `get_meeting_assets` | `meetingId` | none listed | `meeting:read:assets` |
| `search_meetings` | none marked | `q`, `from`, `to`, `page_size`, `next_page_token` | `meeting:read:search` |
| `get_recording_resource` | `meetingId` | `types`, `clip_num`, `play_time`, `raw_passcode`, `encode_passcode` | `cloud_recording:read:content` |
| `recordings_list` | `userId` | `from`, `to`, `meeting_id`, `trash`, `trash_type`, `page_size`, `next_page_token` | `cloud_recording:read:list_user_recordings` |

Both retrieval tools, `get_meeting_assets` and `get_recording_resource`, must be given a `meetingId`. The two discovery tools, `search_meetings` and `recordings_list`, share four parameters: `from`, `to`, `page_size` and `next_page_token`. They differ in what is mandatory, since `recordings_list` needs a `userId` while the skill flags no `search_meetings` parameter as required. Spelling also varies within the catalog, with `recordings_list` accepting `meeting_id` and the retrieval tools using `meetingId`.

No two tools share a required scope. The meeting tools use scopes that begin with `meeting:read`, and the recording tools use scopes that begin with `cloud_recording:read`. A token that is missing required scopes is one cause of the error `-32001 Invalid access token`; an expired or malformed token produces it too. For this error the skill says to refresh the OAuth token and check the MCP-specific scopes.